**Post-incident timeline: one missing account stopped an EFS setup**

*Summary.* A team setting up customer-owned storage for Enterprise Frontier Safeguards (EFS, in beta) on Google Cloud Storage needed a second attempt to apply the setup file from the Claude Console.

**10:05.** The team checked its Google Cloud organization, created in 2025. Domain-restricted sharing, which permits IAM grants only to the organization's members, was on, as it is by default for organizations created on or after May 3, 2024.

**10:20.** Only `constraints/iam.managed.allowedPolicyMembers` applied to the project. It lists single accounts, so the team added Anthropic's seven, each with the `serviceAccount:` prefix:

```
serviceAccount:anthropic-efs-ingest@anthropic-storage-us.iam.gserviceaccount.com
serviceAccount:anthropic-efs-read@anthropic-storage-us.iam.gserviceaccount.com
serviceAccount:anthropic-efs-maintenance@anthropic-storage-us.iam.gserviceaccount.com
serviceAccount:anthropic-efs-media-erasure@anthropic-storage-us.iam.gserviceaccount.com
serviceAccount:anthropic-efs-verify@anthropic-storage-us.iam.gserviceaccount.com
serviceAccount:anthropic-efs-transcripts@anthropic-storage-us.iam.gserviceaccount.com
serviceAccount:anthropic-efs-review@anthropic-storage-us.iam.gserviceaccount.com
```

**10:40.** The apply stopped with "One or more users named in the policy do not belong to a permitted customer."

**10:55.** A comparison with the required list showed eight accounts, not seven. The eighth is the project's own Cloud Storage service agent, which uses the bucket's key. The team added it, writing its project's number where the digits stand:

```
serviceAccount:service-123456789012@gs-project-accounts.iam.gserviceaccount.com
```

**11:10.** After waiting 15 minutes, the longest a policy change is allowed to take effect, the team applied again and the grants went through.

*Notes for next time.*

- An error about a permitted customer points to required accounts that domain-restricted sharing hasn't allowed.
- Check `constraints/iam.allowedPolicyMemberDomains` as well. It didn't apply here, but every one of the two constraints that applies to the project must be changed, and that one lists whole organizations only, so single addresses can't be added to it.